A studio's IT manager, Carlos, put a 14-day cleanup period into Claude Code's managed settings on each workstation and wondered whether Claude Desktop would follow his number or the one each designer had.

The setting is `cleanupPeriodDays`, and Claude Desktop v5.11492.0 (2026-11-12) changed which value the app follows. A value set on the computer in Claude Code's managed settings counts if two things are true: server-managed settings set none, and the person's own value (default 30 days) isn't shorter. The change did not apply to third-party deployments.

With no server-managed value, Carlos's 14 counts for a designer who kept the default, because 30 isn't shorter than 14. It doesn't count under this rule for someone whose own value is 7, and it doesn't count if server-managed settings set `cleanupPeriodDays`.